A software engineer who has just joined a law firm's technology team is told to draw a map of everything the lawyers depend on. Coming from retail, he does not know which categories to look for.

Anthropic's guide "Claude for the legal industry" offers a starting inventory. It says that legal work runs on a broad stack made up of contract lifecycle systems, research platforms, document management, e-discovery and data rooms. On top of those sit two things particular to each firm: its precedents and its house style. His map therefore needs five kinds of system plus that firm-specific layer. The guide lays out this stack in order to explain what Claude connects to, and it says Claude connects to all of it.